**I'm new to Claude Code and I always seem to paste the wrong thing when signing in. If I get it wrong, do I have to start over?**

Not since Claude Code 2.1.326. If you paste a verification code or a web address into a sign-in prompt, it now says what to do instead, and the prompt stays open so that you can paste the right code. The changelog links this improvement to anthropics/claude-code#97.

The `/login` screen itself was also improved in 2.1.326. The code goes in a proper text field, and a rejected code shows the reason underneath it. If your terminal window is short, pasting scrolls the field into view.